An online florist's bouquet-suggestion feature calls the Claude API, and the owner wants it "quicker for customers." The developer has to decide which customers' requests to measure: ordinary ones or the unlucky slow ones.

Percentiles name those groups, and `/claude-api latency-optimize` offers three:

- **Typical, p50:** the middle request, with half faster and half slower.
- **Slow, p90:** the slowest 1 in 10.
- **Slowest, p99:** the slowest 1 in 100, which needs many tasks to measure reliably.

The owner mentioned no slow outliers, no deadline and no target, so the default applies: the typical wait, meaning the median (p50), with no target. Had the complaint been that suggestions occasionally hang, or that they must arrive before a cutoff, that default would no longer fit. A numeric target can be stated in the free-text answer to the workflow's questions.